**Q: I'm new to all this. If Claude makes me a presentation, am I stuck viewing it in the app, or can I get a real PowerPoint file out?**

You can get a file out. Claude Slides, which Anthropic launched in beta on paid plans on September 16, 2026, works by request: you ask for a presentation and Claude drafts the slides. Its companion, Claude Docs, launched the same day, and there you ask for a document and write it together with Claude. Anthropic says you can edit directly, present straight from Claude, or download as PowerPoint or PDF. On Enterprise, admins choose when these beta tools are turned on.